# How to prepare SSH hosts for the Claude Desktop 6.28899 releases

The Code tab of Claude Desktop can run sessions on a remote host over SSH. Two releases in November 2026 affected how administrators set up those hosts.

| Desktop version | Date | Bundled Claude Code |
|---|---|---|
| v6.28899.2 | 2026-11-19 | 2.1.328 |
| v6.28899.6 | 2026-11-20 | 2.1.330 |

Both releases listed SSH helper version e7672c0ae0f00f48e6a334d0647132f6490a5f6c and SSH host launcher contracts 1 (sessions) and 2 (plugin commands), so the helper was the same across the two.

**Step 1: stage Claude Code first.** With v6.28899.6, SSH hosts needed Claude Code 2.1.330. Administrators who installed Claude Code on hosts themselves, or served it from their own mirror, had to add 2.1.330 there before computers took the update. Until that was done, updated computers couldn't start SSH sessions on those hosts and might not reach sessions already running.

**Step 2: check what happens at login.** From v6.28899.2, SSH setup declined to connect to a Linux, macOS or Git Bash host whose login wrapper, `ForceCommand` or startup file dropped or altered the first line printed by setup's first command. A banner that appeared ahead of that line was harmless. The file `ssh.log` on the person's computer showed what arrived instead.

**Step 3: move project plugins.** A breaking change in v6.28899.2 made SSH sessions ignore the plugin settings of a project on the local computer. Project-scope and local-scope plugins stopped reaching the same path on the host, so they had to be installed on the host or at user scope. User-scope plugins that the project had turned off began to reach the host, unless managed or user settings stopped them.